Adaeze designs proposals for an event-planning agency. When she tries to describe the agency's style to Claude in words alone, she struggles: the tone, the layout and the pricing conventions are easier to show than to explain.

When she creates a Claude skill through conversation (a skill is a playbook that teaches Claude a specific workflow), she can show them. In the chat where she asks for the skill, she uploads materials that demonstrate her approach: the proposal template she uses, a few past proposals she is proud of, the agency's brand guidelines, and the data file of vendor rates she refers to. She can also mention any connected tools that Claude should use for the task. Claude organizes what she has provided as it builds the skill.